**When Claude says it can't read a public Slack channel**

Search results and a channel's complete history are two different levels of access for Claude Tag, the Slack version of Claude. Search can surface messages from public channels, but going through everything in one requires Claude to have joined it. So if Claude reports that a public channel is unreadable, open that channel and type `/invite @Claude` there, which makes Claude a member.